**Chainguard on Claude Marketplace: An Overview**

Chainguard is a software supply chain security product that appears on Claude Marketplace with the label "Powered by Claude." A software supply chain is the set of components, including open source packages, that go into an application. The company describes itself as "the trusted source for open source, built for engineers and AI agents."

According to its Marketplace listing, Chainguard supplies those engineers and agents with artifacts that are hardened, trusted and production-ready. The listing names three purposes for which organizations use it: preventing AI supply chain attacks, increasing engineering velocity while reducing toil, and maintaining continuous compliance.

The capability that the listing describes in most detail is vulnerability hunting with Mythos. Chainguard provides a harness, meaning the surrounding setup in which the testing runs, and with that harness Mythos searches a live build of the customer's application for exploitable vulnerabilities. For the vulnerabilities that prove reproducible, Chainguard then builds custom remediation recommendations. The work is therefore divided: Mythos does the hunting, while Chainguard supplies the harness and the recommendations.

Chainguard's phrase for this arrangement is "Mythos without Mythos access." A team receives the benefit of Mythos vulnerability hunting on its own applications, and it does not need access of its own to Mythos in order to get that benefit.